While implementing a Model Context Protocol (MCP) server, Lena noticed an ambiguous sentence in the specification and drafted a better one. She has never held a role in the project and planned to send the fix as a pull request, as she would for any open source code.

The MCP Contributor Ladder sets a limit here. Pull requests on the specification repository are opened by Members, the established contributors who have GitHub organization membership and triage rights. Lena is not a Member yet, but issues and group meetings are open to all, so she can raise the wording in an issue.

The rule is specific to the specification repository. Other MCP repositories set their own pull request rules in their contributing guides, so Lena should read a repository's guide before opening a pull request there.